A user who doesn't have an enforcement playbook or open source policy at hand during ip-legal setup can say "skip for now," and the missing item is flagged in their practice profile to be filled in later. The other two ways to supply an upload or seed document are pasting its contents or sharing a file path. Questions needing a typed reply are announced as such, and Claude is told to wait for the response before continuing. Both behaviors are set out in the `cold-start-interview` skill of the ip-legal plugin in Anthropic's claude-for-legal repository.